A new hire at a camping-gear rental site asks whether one good signature is enough for their Access Transparency check to accept the log's latest signed summary. That summary is called a checkpoint: a short signed statement that commits to every entry in Claude Platform's transparency log (beta) through a Merkle tree hash. Anthropic's verifier, `axt-verify`, holds a served checkpoint to three conditions:

- Its origin must be yours, derived from the organization UUID passed with `--org`.
- It must have a valid signature from every key built into the installed release, so a release with more than one key needs more than one signature.
- It must be a well-formed signed note. A root hash that is not 32 bytes, for example, breaks this rule.

A checkpoint that misses any of these makes `axt-verify` exit with status `1`, a verification failure.